Round three gave a city parking-permit FAQ bot, built on Claude, its biggest jump, and the developer wants to port that edit to a sibling bot. Her git history lumps several rounds into one commit, and she no longer remembers the reasoning.

The eval hill-climbing layout, the on-disk record of a run, change and rerun loop, gives each round its own directory (`v1/`, `v2/` and so on) under `.claude/hillclimb/<flow>/`:

```
v3/
  change.md
  change.patch
  results.jsonl
  summary.json
  traces/<id>_rep<k>.json
```

`change.md` says what changed that round and why, as written by the analyzer that proposed it. `change.patch` is the actual diff applied to the codebase. The round's own results, summary and transcripts sit beside them. With this layout she would read `v3/change.md` for the rationale, take the edit from `v3/change.patch`, and check its effect in `v3/results.jsonl`.